An architecture sketch at a newsroom fact-sheet tool shows two Anthropic workspaces, one for publishers whose retained conversations go to the company's own bucket and one for everyone else, with both calling Claude through a single Google Cloud project.

The sketch draws the line in the wrong place. Most documentation for Enterprise Frontier Safeguards (EFS), a beta that Google Cloud calls Preview, is written for Claude Platform, where a workspace separates EFS traffic from other traffic. On Claude Models on Google Cloud (Google managed), the Google Cloud project does the separating.

The corrected design has one project only for end customers with EFS, and other projects for the company's own traffic and for publishers without EFS. This matters in practice, because on the models that EFS covers, the EFS project refuses requests that have no active user profile.